**Polywhaler and the Trade Score**

Polywhaler is a plugin listed in the Claude marketplace. It tracks whale trades, meaning the large trades behind prediction markets. With the plugin connected, Claude can look up these trades on Polymarket and Kalshi, see which wallets placed them, and read Polywhaler's analysis of that flow.

The basic unit of this research is the individual trade. Claude can retrieve the largest recent trades and narrow them by market, category, side, size, wallet or date. Each Polymarket buy comes with a trade score, and once a market resolves, the data also shows how the trade did.

The trade score is a number from 0 to 100 that reads one Polymarket buy. It draws on five things:

1. how large a stake the buy puts on long odds
2. the kind of market
3. the buy's share of the market's volume
4. the age of the wallet
5. the timing

Polywhaler's listing sets limits on how the number should be read. The score is about the buy, not the trader. A specialist can score high on a routine bet, and a high score is not evidence of insider trading. The listing describes the score as an algorithmic estimate made from public trading activity. It is not a finding about any person, and it is not financial advice.